**`spring-ai-starter-mcp-server` and `spring-web` dependencies**

`org.springframework.ai:spring-ai-starter-mcp-server` and `org.springframework:spring-web` are the two dependencies required by the Spring AI Java weather server for the Model Context Protocol (MCP). They are added after the project is bootstrapped with the Spring Initializer. In Maven, each one is declared by its groupId and artifactId:

```xml
<dependencies>
      <dependency>
          <groupId>org.springframework.ai</groupId>
          <artifactId>spring-ai-starter-mcp-server</artifactId>
      </dependency>

      <dependency>
          <groupId>org.springframework</groupId>
          <artifactId>spring-web</artifactId>
      </dependency>
</dependencies>
```

Gradle projects declare the same pair as `implementation` dependencies.